**Q: Zoom Video SDK on Android: initialize the SDK first, then grab a token right before joining. Correct?**

Not in the order given by the Zoom plugin for Claude, a partner-built plugin in Anthropic's `knowledge-work-plugins` repository. Its Android Lifecycle Workflow page puts the token first. Step 1 of the operational sequence reads, "Request token from backend using app auth context." The Android app asks its backend for the token, using the app's auth context, before it initializes the Video SDK and before it joins a session. The page's flowchart agrees: it opens with "Fetch token from backend", and "Initialize Video SDK" follows. The app later supplies that token when it joins the session.